An engineering director at a lending company has to tell his board whether any large financial app has measured results from using AI to build software. He needs outcomes he can attribute, not impressions.

Anthropic's customer story on CRED, an Indian fintech company, gives him four. CRED used Claude across its software development lifecycle, the path from designing a solution through implementing and testing it. The story lists what CRED achieved:

- 2x faster execution speed for delivering features and fixes
- A 10% increase in test coverage across existing codebases
- Greater testing and observability coverage
- Independent end-to-end project delivery for previously lower-priority initiatives

Only the first two results come with numbers, so the director should present the other two as qualitative. All four are CRED's results as reported in Anthropic's story, and he should label them that way.